The Hugging Face tech-news-embeddings dataset arrives with precomputed vectors, but the Claude and MongoDB RAG tutorial in the Claude Cookbook (March 2024) replaces them with fresh ones from a VoyageAI embedding model. For that reason it discards the existing `embedding` column before any data goes into MongoDB. It also discards `_id`, a column unnecessary for the remaining steps. Both removals use the pandas `drop` method on `combined_df`, the DataFrame of downloaded articles, in Python:

```python
combined_df = combined_df.drop(columns=["_id"])
combined_df = combined_df.drop(columns=["embedding"])
```